**Q: How does exam-forecast (law-student plugin) suggest dividing study time?**

Into three tiers. The exam-forecast skill in Anthropic's claude-for-legal repository bases its study emphasis recommendation on both past exam patterns and current syllabus coverage.

- **Heavy** covers the topics likely to anchor the exam and gets 40-50% of study time.
- **Moderate** covers supporting topics and gets 30-40%.
- **Sanity check** covers topics that were taught but are historically under-represented on the professor's exams, and it gets 10-20%, "just in case".

Each tier comes with a range rather than a single figure. Even the lowest tier receives some time, since the skill treats its forecast as a way to weight review and not as a way to eliminate topics.